**My own check passed, so can I ignore the warning?**

An executor model whose self-written test succeeds has not disproved a stronger model's advice, since the test is probably looking at something other than the advice's concern. What does justify adapting is a recommended step that was followed and failed in practice, or a primary source such as a file or paper that contradicts a particular claim. Otherwise the guidance deserves serious weight. Anthropic's suggested advice-handling block for the beta advisor tool (`advisor_20260301`) on the Claude API puts this standard in the executor's system prompt.